**`PreSkillShellCommand` version requirement (Claude Code)**

The `PreSkillShellCommand` hook event, which runs before a shell command that executes while a skill loads, requires Claude Code v2.1.332 or later. The requirement includes the desktop app and the VS Code extension. Update Claude Code before adding the hook, because earlier versions run these injected commands without calling it. A minimum version can be enforced with `requiredMinimumVersion`.